**Experienced with webhooks, new to Managed Agents: do all the `*.updated` types behave the same way?**

They don't. Each of the four has its own trigger:

| Type | Trigger |
|---|---|
| `agent.updated` | A new agent version is published. An update that creates no version fires nothing. |
| `environment.updated` | At least one field changed. A no-op update fires nothing. |
| `session.updated` | Session properties such as name or configuration changed. |
| `deployment.updated` | Deployment properties changed, for example an edited schedule. |

A cache that refreshes agents only on `agent.updated` will therefore miss edits that publish no version. The payload holds just the type and resource IDs, so fetch the resource to see its current values.